Get Connector Request Block is an endpoint of the Claude API's Connectors API, called as `GET /v1/organizations/connector_request_blocks/{directory_connector_id}`. It retrieves the organization's Connector Request Block for one directory connector, meaning the record that stops members from asking for that connector. The Connectors API is in beta, so each call needs the header `anthropic-beta: ce-connectors-2026-09-16`. Only Claude Enterprise organizations can use it. Claude Platform (Claude Console) organizations and organizations with HIPAA readiness enabled cannot.